"One moment" reaches the players of a board game rules helper built on Claude Opus 5.6, yet the longer explanation of which rulebook chapter it will open next never does. The app prints only `text` blocks, and the developer suspects a bug.

This is how Claude Opus 5.6 divides the notes it writes between tool calls, and Claude Sonnet 5.6 and Claude Sonnet 5.5 do the same. Length decides the block type. A note longer than a sentence or two is a progress update (a beta feature) and is returned as a `thinking` block. A briefer remark stays in a `text` block.

To display both kinds, the app keeps printing `text` blocks and also prints `thinking` blocks that have text. It requests thinking `display: "updates"` with the `thinking-display-updates-2026-08-18` beta, because the default, `"omitted"`, leaves update blocks empty.